A policy researcher has a regulatory slide with four subsections of nested bullets: open banking, real-time payments, digital assets, and compliance. Three read fine. The fourth is overloaded, and he doesn't want a rewrite to disturb the parts he already likes.

Claude for PowerPoint suits this job because it knows which slide and object are selected. He selects only the compliance and data governance section, then writes: "Simplify this section. It currently lists DORA, GDPR, the RegTech market figure, and regulatory sandboxes. Condense it into one line that captures the key point." Claude rewrites that section as one line. The other three sections stay untouched, since Claude modifies only the selected content. Selecting first and instructing second is what makes such targeted edits fast.